# How to make `bash` calls safe to run from several scripts

These steps are for Claude Managed Agents sessions with async tools (beta, header `managed-agents-2026-04-01`), where the agent's scripts make the tool calls. The example builds a report in a project directory.

**1. Put the setup inside each call.** In a cloud environment, the working directory and environment variables can persist from call to call, even when the calls come from different scripts. The shell can also restart at any time, so earlier state may be missing or may belong to another script.

```bash
cd /work/reports && REGION=west ./build_report.sh
```

**2. Give each job its own output path.** Calls can execute simultaneously even when they change the same files. The opposite is also possible, because the API never promises that two given calls overlap. The job should be correct in both situations.

**3. Assume no particular order.** All scripts of a thread share that thread's shell in a cloud environment. The server can make a `bash` call wait for the running one to end, whichever script issued it. A call that is waiting for your confirmation does not occupy the shell, so calls made after it can run ahead of it. A self-hosted sandbox differs: several `bash` calls can be open together, and the worker picks the shell for each.

**4. Publish results only when complete.** If the agent ends a script in a cloud environment, or the server ends it at the memory limit, the running command ends too, along with background processes that it started. No cleanup runs, so locks and half-written files can be left behind.

```bash
cd /work/reports && ./render.sh > west.tmp && mv west.tmp west.csv
```